**Q: Most examples I find are Python. What should I install to call Claude Models on Google Cloud (Google managed) from PHP, Ruby or Rust?**

The Anthropic SDK supports all three. PHP pulls in the SDK and `google/auth` with one Composer command:

```bash
composer require anthropic-ai/sdk google/auth
```

Ruby adds two gems, `anthropic` and `googleauth`:

```bash
bundle add anthropic
bundle add googleauth
```

Rust enables the `vertex` feature on the `anthropic` crate and adds `tokio` with two features:

```bash
cargo add anthropic --features vertex
cargo add tokio --features macros,rt-multi-thread
```

The clients to use afterward are `Anthropic\Vertex\Client` in PHP, `Anthropic::VertexClient` in Ruby and `vertex::Client` in Rust.